**Worked example: matching one video project to the Bitmovin plugin for Claude**

Suppose a developer is building a Next.js site that plays recorded sports clips with Bitmovin. This hypothetical project has four stages, and each maps to a part of the Bitmovin plugin in the Claude plugin marketplace.

**Stage 1: encode the clips.** The clips are video on demand (VOD), so the matching skill is `bitmovin-encoding-vod`, which walks a user through creating and starting a Bitmovin VOD encoding. One of its options is H.264 hardware-accelerated sports clips. The alternatives are H.264 fixed ladder, H.264 per-title, AV1 per-title for UGC (user-generated content), and a custom-built template.

**Stage 2: put the player on the page.** Player integration is the plugin's stated purpose: it teaches Claude how to integrate the Bitmovin Web Player SDK, v8 and Player Web X. Its coverage includes React/Next.js/Vue patterns, which suits this site, along with installation, subtitles, ads, analytics, DRM and common pitfalls.

**Stage 3: add tracking.** The developer now wants Bitmovin Analytics / Observability tracking. The `bitmovin-observability-collector-integration` skill exists for this, and it integrates the Bitmovin Observability (Analytics) collector into any video player on any platform.

**Stage 4: explain a change.** Later, the site's rebuffer ratio rises and the developer asks why. That question belongs to `bitmovin-observability-root-cause-analysis`, which uses the Bitmovin Observability MCP to look for the root cause of a shift in a video QoE (quality of experience) metric. Startup time, bitrate, error rate and video-start-failures are other metrics it handles.